**Worked example: a support agent with routine and hard turns**

A team runs a support agent on the Claude API. Most user turns are simple status questions, and a few call for multi-step diagnosis with tools. The team wants shorter waits without losing quality on the hard turns.

They begin with effort, which determines how many tokens the Claude model spends on thinking, text and tool calls, in a mix that depends on the model. Their agent runs in a loop, so they track calls per task too, since the level usually shifts that count. They sweep effort on their eval and alternate the levels throughout the timing period, so that no level is run to completion before another starts.

Suppose the eval shows that a lower level handles status questions well but fails some diagnoses. The team adopts per-message effort, which changes effort between user turns and preserves the cached prefix. The conversation runs at the lower level, and effort rises only on diagnostic turns, with no break in the prompt cache.

A rule is needed to tell the turns apart. Their interface has a "Diagnose a problem" option, so the application already knows the task type. Had it not, they would have needed a classifier, and its delay and errors would count in the results.

Later they consider a different Claude model. They treat that as a migration: the candidate's breaking changes go in behind a flag before any timing, so it runs as it would in production. Only the model they end up choosing receives the full migration.